# Troubleshooting: an MCP skill file fails verification mid-task

**Applies to:** hosts implementing SEP-2640, the MCP Skills Extension proposal (created 2026-04-23, Final; the current MCP specification governs later changes).

**Background.** A skill entry lists the skill's files in `resources`, each with a SHA-256 digest. A host is "acting on" a skill from the moment `SKILL.md` enters the model's context until, at the earliest, it leaves. The host may extend that window but may not shorten it, and throughout the window it holds the entry it loaded the skill from.

**Symptom 1: a fetched file's hash differs from its listed digest.** The bytes may be corrupted or tampered with, or the entry may be stale because the server updated the skill after the listing was fetched. The host MUST NOT use the content under any of these explanations.

**Symptom 2: the model asks for a file inside the skill that the held entry does not list.** A `resources` array is complete, so an extra file means the skill changed. While acting on the skill, the host MUST resolve reads of its files only to listed URIs and MUST handle this read as a verification failure equivalent to a digest mismatch.

**Recovering from staleness.** Fetch the skill's current entry:

```json
{
  "jsonrpc": "2.0",
  "id": 5,
  "method": "skills/get",
  "params": {
    "uri": "skill://pdf-processing/SKILL.md"
  }
}
```

Calling `skills/list` also works and refreshes the catalog. Continue from the `resources` set in the response.

**Side effect to expect.** A content-bound approval is a user's approval tied to a particular `resources` set. The refreshed set differs from the approved one, so that approval is revoked and does not cover the updated skill.